A business analyst at a mortgage company is comparing her loan officers' daily checklist with what they could do from a chat window. One line on the checklist is the step the officers call AUS, and she wants to know whether it can be started, and its earlier runs looked up, from Claude. nCino Mortgage LO MCP, the Claude marketplace plugin that lets loan officers manage their nCino Mortgage pipeline by conversation, includes two tools with AUS in the name:

```
ncino_mortgage_run_aus
ncino_mortgage_fetch_aus_history
```

The first is named for running AUS and the second for fetching AUS history. They appear in the plugin's tool list alongside its loan, loan application, borrower and partner tools. According to the listing, every action taken through the plugin runs against the user's existing permissions and is written to the audit trail.